**Planning a model swap on a Claude Managed Agents agent that has effort set to `low`. Does the setting carry across to the new model?**

It does not carry across on its own. When an update to `POST /v1/agents/{id}` changes the `id` inside the `model` object and says nothing about `effort`, the level resets to the new model's default. State the level in the same request to keep it:

```json
{"model": {"id": "claude-opus-5-6", "effort": "low"}}
```

The stored level survives an omitted `effort` only when the `id` you send matches the one already stored. In that case the level is left alone.

This exception covers `effort` and nothing else. The remaining `model` fields are replaced with the object, so an agent with an inference geo pin needs `inference_geo` included as well, or the pin is cleared.